**Can any participant start a cloud recording in a Zoom Video SDK web session, or does it have to be the host?**

It has to be the host. In the Zoom Video SDK for Web, as described in the Zoom plugin's video-sdk skill reference in anthropics/knowledge-work-plugins, only the host (role=1) can start or stop recording. The host gets a recording client from the session client and calls its cloud recording methods. Status changes arrive through the `recording-change` event as `payload.status`.

```javascript
const recordingClient = client.getRecordingClient();

// Start cloud recording
await recordingClient.startCloudRecording();

// Stop recording
await recordingClient.stopCloudRecording();

// Listen for recording status changes
client.on('recording-change', (payload) => {
  console.log('Recording status:', payload.status);
});
```

Here `client` is the object returned by `ZoomVideo.createClient()`. The listener is registered on `client` itself, while starting and stopping go through `recordingClient`.